**Claude Code v2.1.307 and the locked Mac login keychain**

Claude Code v2.1.307 marks a difference in how the Claude Agent SDK reports a Model Context Protocol (MCP) server, a provider of external tools, when a Mac's login keychain is locked. Before that version, the status in this case was `needs-auth` instead of `failed`. The `failed` status, with an `error` starting with `Couldn't read the stored credentials` or `A request to MCP server`, indicates that Claude Code couldn't read its credential store.